**Q: I ran `/effort ultracode` yesterday and assumed it was permanent. How do I toggle it properly in Claude Code?**

That command only covers the session you run it in. `/effort ultracode` and `/effort ultracode on` both enable ultracode for the session, and `/effort ultracode off` disables it:

```
/effort ultracode on
/effort ultracode off
```

For a choice that persists, use the `ultracode` settings key, not the command. Mind your version too: the `on` and `off` arguments were not accepted before Claude Code v2.1.284, so you need that release or later to use them.